**Q: I assumed fallback credit was only for the first-party Claude API. We run on Amazon Bedrock, so are we out of luck?**

You can use it. Fallback credit, which lets you retry a refused request on another model without paying to cache the conversation twice, is in beta on the Claude API, Amazon Bedrock, Amazon Bedrock (bedrock-runtime), Claude Platform on AWS, Microsoft Foundry, and Claude Models on Google Cloud in both the Anthropic managed and Google managed forms.

One detail affects you directly. Amazon Bedrock and Claude Models on Google Cloud (Google managed) have no workspaces, so on those platforms the credit token from a refusal is bound to your caller identity. The beta header is `fallback-credit-2026-07-01`.